**Worked Example: A Lost Draft and a Silent Listener in Zoom Contact Center**

Suppose a developer has built a Zoom Contact Center web chat integration with two faults. A draft message disappears when the user switches from one engagement to another, and the handler for end events never runs. The Contact Center Web 5-Minute Preflight Runbook, from the partner-built Zoom plugin in Anthropic's knowledge-work-plugins repository, addresses both.

*The lost draft.* The code keeps one shared state object, as though only a single engagement would ever exist. The runbook advises against that assumption and says to track state by `engagementId`, the identifier of an engagement. It also says to keep service and channel state isolated per active engagement, and to handle context-switch events without losing draft or chat workflow state. The developer therefore stores each draft under its `engagementId`.

*The silent handler.* For missing events, the runbook's decision tree names a listener that was registered too late or one that detached unexpectedly. The developer finds that the listener is attached after the channel UI has started, which breaks the runbook's lifecycle order. That order begins with initializing the SDK context early. Getting the channel service and registering listeners or delegates comes second, before any actions. Authentication or login follows where required, and the last stage starts or fetches the channel UI and handles engagement status transitions. Registration moves up to the second stage.

*Verification.* The runbook's quick probes serve as the test: the engagement context and status APIs should return valid values, one full start/end flow should work for the target channel, and listener callbacks should fire on switch and end events with no stale state.